The create skill is the part of the CoDesign plugin, found in the Claude marketplace, that is used when a user asks to create, generate or make a new design from a prompt. Examples in its description include a deck or slides, a poster, a flyer, a social post and a business card. Video is covered too: an animated post, a reel, or a clip with music or voiceover.